**The panel's showing a fault code. What does the breakdown-diagnosis skill in the Claude for Manufacturing plugin do with it?**

The skill instructs Claude to take the fault code the machine is displaying and match it to the manufacturer's own troubleshooting tree in the manual. Claude is also told to cite the page, so the match points to a specific place in the manufacturer's PDF. The manual is one of five evidence sources that the breakdown-diagnosis skill in Anthropic's Claude for Manufacturing plugin draws on, and its troubleshooting trees are keyed to fault codes, which is what makes the match possible. A fault code can also be read from a technician's photo of the machine's panel, since photos are another of the five sources.